One row per document, with a citation for every cell, is the diligence format that Anthropic's Claude for Legal produces through `/corporate-legal:tabular-review`, a command of its corporate-legal plugin. For issues in documents held in a virtual data room (VDR), extracted per house thresholds, the plugin offers `/corporate-legal:diligence-issue-extraction`. The disclosure schedule of material contracts is built by a third diligence command, `/corporate-legal:material-contract-schedule`.